**When one request shape is enough, and when it isn't**

A developer who wants to know whether caching, a trimmed prompt or a per-call setting shortens the wait on a Claude API workload can time one request shape with a probe. If the change instead affects what the model reads or produces over the course of a task, only the project's whole eval can see the effect. Both choices follow one principle: pick the cheapest route that can see the change.